Older models such as `claude-haiku-4-5-20251001`, `claude-opus-4-5-20251101`, `claude-sonnet-4-6` and `claude-opus-4-6` can stream status lines while they think, and so can newer ones: `claude-fable-5-2`, `claude-mythos-5-2`, `claude-mythos-preview`, `claude-opus-5-6`, `claude-sonnet-5-6` and `claude-haiku-5-5`. All of them support thinking titles, the beta Claude Messages API feature that works on Claude 4 and later models. Titles aren't tied to one thinking mode. They work with extended thinking and with adaptive thinking, where a streamed Python SDK request passes `thinking={"type": "adaptive", "display": "titles"}` along with the `thinking-display-titles-2026-12-01` beta.